**Q: We track Claude API spend by workspace. If we move our services from API keys to Workload Identity Federation, will that usage stop showing up where it does today?**

Attribution still works by workspace. Workload Identity Federation exchanges a JWT from your identity provider for a short-lived Anthropic access token, and each of these federated tokens is scoped to one workspace. The token follows that workspace's usage attribution, the same as an API key does. It also follows that workspace's rate limits.

What matters in the migration is which workspace each token lands in. If a service's API key belonged to your "search" workspace, scope its federated token to "search" as well, and make sure that its service account is a member there. A token scoped to a different workspace is attributed and rate limited under that workspace instead.